Sampled is one of the values carried in a W3C `traceparent` header, and the Claude API treats it as a switch for its own OpenTelemetry output. If a request arrives with the sampled flag off, the API skips the span for that request and every span that would have appeared under it. Applications that use the Anthropic SDK with SDK tracing don't set this flag by hand: the SDK writes the header, and the flag in it follows whatever the application's OpenTelemetry sampler decided.